**Letting users turn on fast mode in Code sessions in Claude Desktop on 3P**

Fast mode in Code sessions is something an administrator of Claude Desktop on third-party (3P) can offer model by model, leaving users to switch it on. The model has to be written as an object in the `inferenceModels` list, with its ID in `name`. The field that makes the option available is `supportsFastMode`, which this list of placeholder IDs sets on the second entry only:

```json
{
  "inferenceModels": [
    "<first-model-id>",
    { "name": "<second-model-id>", "supportsFastMode": true }
  ]
}
```